**Comparison: what Claude triggers and what a person does in a product-legal launch review**

The launch-review skill, part of the product-legal plugin in Anthropic's claude-for-legal GitHub repository, assigns some follow-up work to Claude and reserves other work for humans. Four situations show the difference.

| Situation | Who acts | Action |
|---|---|---|
| The launch touches personal data | Claude | Runs `/privacy-legal:use-case-triage [feature]` |
| A finding is complex enough to need its own document | Claude | Spawns a deeper assessment through feature-risk-assessment |
| The review raises questions about the product requirements document (PRD) | A human | Asks the product manager |
| The launch outcome should change the risk calibration table | A human | Updates the plugin's CLAUDE.md |

On Claude's side, the privacy route has a second stage. If triage returns PIA REQUIRED or DPIA MANDATORY, meaning a privacy or data protection impact assessment is called for, Claude runs `/privacy-legal:pia-generation [feature]`. The skill wants that command actually triggered, and says that merely noting "PIA needed" is not enough. For the deeper risk assessment, it offers a children's product and a novel AI feature as examples of findings that can warrant a separate document.

On the human side, the skill explains that PRDs are often out of date or wrong, which is why the review cannot replace a conversation with the product manager. It also does not recalibrate after the fact. The calibration table describes what blocks a launch at a particular company. If a launch goes fine or goes badly in a way that should alter it, a person makes the edit in `~/.claude/plugins/config/claude-for-legal/product-legal/CLAUDE.md`.